**The `verification` challenge and retryable statuses (MCP Events)**

The `verification` challenge is the signed POST with which an MCP server confirms that a callback URL wants webhook deliveries:

```json
{"type":"verification","challenge":"<nonce>"}
```

Under the MCP Events extension (SEP-3415, created 2026-10-05), on a first subscribe this challenge is answered within the `events/subscribe` call itself. The retryable-status guidance that covers ordinary webhook event delivery does not extend to it. The endpoint proves intent by echoing the nonce in a `2xx` body, and any non-`2xx` response makes `events/subscribe` fail with `CallbackEndpointError`.